`/imessage:configure`, a skill in the iMessage plugin for Claude Code, tells Claude how to react on finding the policy set to `pairing`: flag it immediately, without waiting to be asked. The suggested wording is "Your policy is `pairing`, which auto-replies a code to every contact who texts this Mac. Switch back to `allowlist`?" Claude is also told to offer the command that makes the switch:

```
/imessage:access policy allowlist
```